**A bar chart summarized with the wrong values**

Claude Sonnet 5.6 returns figures that do not match a bar chart. Start with the file itself: is it sharp, high-quality, and the right way up? When the picture passes, rework the request with prompt engineering techniques. Only an error that survives both efforts needs reporting, either through the thumbs up/down flag in claude.ai or through support at https://support.claude.com/. This order is the troubleshooting sequence for Claude vision.